**Q: Can someone walk me through what happens between a user's question and the answer when a RAG system with Claude uses chunk summaries?**

The Claude Cookbook retrieval augmented generation (RAG) guide, published July 2, 2024, calls this summary-indexed retrieval, its Level 2, and describes three steps. First, the query embedding is used to search the vector database for the top k most similar documents; the guide's Python code uses `k=3`. The stored embeddings already combine each chunk's heading, original text and a 2-3 sentence summary written by Claude. Second, each retrieved document contributes its chunk heading, summary and full text to the context given to the LLM. Third, the LLM generates its answer to the user's query from that enriched context.